**Will the scripted agent find the team's checklists?**

Hiro's team already uses saved review checklists in the Claude Code CLI, stored under `.claude/skills/`. He is now writing a nightly TypeScript job with the Claude Agent SDK and expects to wire each checklist in by hand.

No wiring is needed. Those checklists are skills, markdown files of specialized knowledge and workflows, and the SDK discovers skills from the filesystem through `settingSources`. With `"project"` in the list, skills in `.claude/skills/` are found automatically. If the `skills` option on `query()` is omitted, discovered user and project skills are enabled and the Skill tool is available, matching the CLI's behavior.

```typescript
options: {
  settingSources: ["user", "project"],
  allowedTools: ["Read", "Grep", "Glob"]
}
```

With these options, Hiro's job has the project skills along with his user skills from `~/.claude/skills/`, although `skills` is never set.